On a Kubernetes cluster, a hospital supply team adds an inventory lookup server for Claude. The route's host and port look right, but calls to the new server fail. The team runs an MCP tunnel in Claude Enterprise, installed with Helm, and has the chart's egress policy switched on.

With that policy on, a route alone may not be enough. When the tunnel's proxy logs `DNS lookup failed` or `upstream connection failed`, the Model Context Protocol (MCP) server also needs a place in `networkPolicy.egress.mcpServers`. This is a top-level value of the Helm chart.

The team adds the inventory server to that list in `values.yaml` and applies the change. If the list was empty, they enter their other MCP servers as well, because the first entry ends the default rule allowing all pods in the release's namespace.